Tomasz is writing a Model Context Protocol (MCP) client for a lab's instrument-control software, which starts each server as a child process. His first message is meant to find out how old the server is, and he is hunting for a header or command-line flag in which to state the protocol version he would like to speak.

Under the stdio transport of MCP specification 2026-07-28, that first message is the `server/discover` probe, and the client's preferred modern protocol version goes in the request's `_meta`. "Modern" here means a version that uses per-request metadata rather than the legacy `initialize` handshake. The stdio transport has no header layer: request metadata, including the protocol version, travels inline in the JSON-RPC body under `_meta.io.modelcontextprotocol/*` fields. Tomasz therefore sets his preferred modern version there and writes the probe as one line to `stdin`.